**Questions and answers: people, goals and hiring through BambooHR and Claude**

*Can Claude explain a company's reporting structure?*
With BambooHR connected through its listing in the Claude marketplace, Claude can say who reports to whom. An employee's job history is something it can pull as well.

*What can Claude do with goals?*
It can create goals and milestones, and it can update them.

*Which goal tools does the BambooHR listing name?*
A tool is an individual operation available to Claude through the connection. For goals themselves, the listing includes `create-goal`, `close-goal` and `delete-goal`. For comments on goals it includes `create-goal-comment` and `delete-goal-comment`. The other goal tools named are `get-alignable-goal-options`, `get-goal-aggregate`, `get-goals-aggregate-v1_2` and `get-goals-filters-v1_2`.

*Does the connection reach into hiring?*
Yes. Claude can review applicants and see where each one sits in the hiring pipeline.

*Is there anything for companies with workers in other countries?*
There is, on one condition. Customers who hire through BambooHR's employer of record offering can also use the connection to see global workers, to see which onboarding steps remain outstanding, and to find out which countries they can hire in. The listing ties these three abilities to customers of that offering, while it describes reporting lines, job history, applicants and goals without that condition.